**Finding out which MCP servers connected in an Agent SDK query**

To learn whether each MCP server, an external tool provider, is `"connected"`, `"pending"`, `"failed"`, `"needs-auth"` or `"disabled"`, a Claude Agent SDK application reads a message that arrives at the beginning of every query. Those five strings are the possible values of each server's `status` field. Claude Code delivers them in the `system` message whose subtype is `init`. Python code gets at them through `SystemMessage`:

```python
if isinstance(message, SystemMessage) and message.subtype == "init":
    print("MCP servers:", message.data.get("mcp_servers"))
```